**Q: With most webhook providers I get the signing secret back after registering. I subscribed to MCP events and can't find one in the response. Where does it come from?**

It comes from you. In the MCP Events extension (SEP-3415, created 2026-10-05, Final), the client supplies the signing secret in `delivery.secret` on `events/subscribe`. It is REQUIRED, and the server never generates one.

This places the secret with the party that verifies deliveries. The receiver can verify the first POST with no coordination after the subscribe, and a subscription pointed at an endpoint that did not originate the secret fails verification by construction.

The value must be `whsec_` followed by base64 that decodes to 24 to 64 bytes, and servers MUST reject anything else. Client SDKs SHOULD generate it from a CSPRNG (a cryptographically secure random generator) by default.